**Bash cost-tracking script for the Claude Code status line**

The Bash cost-tracking example prints the model name, estimated session cost and duration in Claude Code's status line, the customizable bar at the bottom of the interface. It captures the session JSON from stdin with `input=$(cat)` and parses it with `jq`, where `// 0` substitutes zero for a null value. `printf '$%.2f'` formats the cost as currency.

```bash
#!/bin/bash
input=$(cat)

MODEL=$(echo "$input" | jq -r '.model.display_name')
COST=$(echo "$input" | jq -r '.cost.total_cost_usd // 0')
DURATION_MS=$(echo "$input" | jq -r '.cost.total_duration_ms // 0')

COST_FMT=$(printf '$%.2f' "$COST")
DURATION_SEC=$((DURATION_MS / 1000))
MINS=$((DURATION_SEC / 60))
SECS=$((DURATION_SEC % 60))

echo "[$MODEL] 💰 $COST_FMT | ⏱️ ${MINS}m ${SECS}s"
```